Who does what when a break-in is suspected? A furniture retailer's incident checklist assigns everything to one engineer, including the private connection that lets Claude query warehouse stock.

That connection is an MCP tunnel in Claude Enterprise, and its compromise response needs two people who start together:

- **An Owner**, meaning someone with the Owner or Primary Owner role, begins by archiving the tunnel and handles the steps that name the Owner.
- **The engineer who runs the stack** begins by saving the logs, takes the remaining steps, and runs the commands in each cluster and host.

The engineer's side has a limit. Once the logs are saved, he continues only for a tunnel that has been archived. The check of each tunnel is the one exception. The retailer's checklist therefore needs an Owner's name beside the engineer's.